A machine learning researcher wants his cloud sessions fully prepared, so his setup script pulls a large Docker image, then syncs the project's entire dependency tree, then downloads model weights. New Claude Code cloud sessions now hang during setup.

All three of those steps are typical culprits. A Claude Code cloud environment's setup script has roughly five minutes to build the environment cache. Pulling large Docker images, syncing full dependency trees, and downloading model weights often push the total over that limit. The risk is higher when heavy steps run one after another, as his do.

He looks at these steps first when trimming the script to finish reliably in under five minutes. Independent installs can run in parallel with `&` and a final `wait`, and the largest downloads can move to a SessionStart hook that launches them in the background.